**From approval to Covered Models under Legacy ZDR on two cloud platforms**

To use supported Covered Models (models that require data retention) under Legacy zero data retention on Claude Platform on AWS or Claude Models on Google Cloud (Anthropic managed), a company approved through the Enterprise Frontier Safeguards (EFS, in beta) application asks its account team or support to set an eligible organization to internal use. The Verification Portal doesn't ask that question on these platforms. With the setting applied, the organization has what Anthropic calls the data retention exemption.